Refreshing a set of plugins that came from a marketplace archive in Claude for Government can also delete some of them. When the administrator uploads the newer archive on the **Plugins** card, previously added plugins that it no longer contains are dropped, although the preview offers a choice to keep them. The refresh and the removal both cover the plugins grouped under one label, which must match the earlier upload's and is prefilled from the marketplace's name. That label is the **Tag**.